`claude_plugin_downloaded` appears in the Claude Compliance API feed (`GET /v1/compliance/activities`) when the archive of the plugin version a member was served is downloaded to install or update that plugin in one of the member's Claude apps. The apps covered are Claude in the browser, the Claude desktop app, Claude Code, and a cloud session. The activity carries `marketplace_id` for the marketplace the plugin belongs to and `plugin_id` for the plugin. Its `plugin_version_id` is optional and is unset for a plugin that predates version records.